To get back to a document that Claude drafted in an earlier chat, open the Artifacts tab: every document made with Claude Docs is stored there and can be reached from whichever conversation you are in. These documents live in your Claude account as rich text, so headings, tables, and similar formatting are supported. A single one can also be split across several tabs that work like notebook sections. Claude Docs calls such a document a doc.